Inference hooks, a Claude Enterprise feature, govern the inference requests behind a user's conversation or session by sending them to the organization's AI security server for an allow or deny verdict. System prompts and tool definitions are never part of what the server receives. Content that a user provides outside a message might not be inspected. Saved preferences, project instructions, project documents and selected code are examples of such content.